Months ago, a developer linked a path under `/tmp` to a folder on a bigger drive and forgot about it. Now Claude Code on her Linux machine stops at launch:

```text
Temp directory /tmp/claude-501 is not a directory (may be an attacker-planted symlink). Refusing to use it. Set CLAUDE_CODE_TMPDIR to a directory you control, or ask an administrator to remove it.
```

On macOS and Linux, Claude Code runs safety checks on whatever already exists at the path of its private temp directory, `claude-<uid>`. An entry that `is not a directory` is refused because an attacker may have planted a symlink there, and Claude Code exits with code 1.

The fix is to remove the symlink that the error names, here `/tmp/claude-501`, and to leave its target alone. She deletes the link itself, keeps the folder it pointed to, and starts Claude Code again.